**`Anthropic.ClaudeCode` in WinGet**

`Anthropic.ClaudeCode` is the identifier used to install Claude Code through WinGet. The install command is:

```powershell
winget install Anthropic.ClaudeCode
```

A WinGet installation does not auto-update, unlike the native install of Claude Code, which updates in the background. To get the latest features and security fixes, run the upgrade command periodically:

```powershell
winget upgrade Anthropic.ClaudeCode
```